Placing content in a custom Zoom layout uses one shared set of fields: `x` and `y` for position, `width` and `height` for size, and `zIndex`. To position a person's video feed, a Zoom App adds `participantUUID` and calls `zoomSdk.drawParticipant()`. For an overlay image it adds `imageData`, for instance from `canvas.toDataURL()`, and calls `zoomSdk.drawImage()`. The Zoom plugin's zoom-apps-sdk skill presents both as part of the Zoom Apps SDK Layers API, with this image example:

```javascript
await zoomSdk.drawImage({
  imageData: canvas.toDataURL(),
  x: 0, y: 0, width: 1280, height: 720, zIndex: 0
});
```